**Is fallback credit GA now, and can my Managed Agents use it?**

*I'd heard it was standard everywhere and needed no header.*

Neither is true. Fallback credit is in beta, works on select Claude models, and is offered only on the Messages API. Managed Agents doesn't support it.

The feature lowers the cost of retrying a refused request on another model, and you need to handle it only when you write that retry yourself. Server-side fallback and client-side fallback already apply the credit for you. For a hand-written retry, send the `fallback-credit-2026-07-01` beta header on the first request and on the retry, then put the refusal's `fallback_credit_token` on the retry. In the Python SDK, the header goes in `betas=["fallback-credit-2026-07-01"]` on `client.beta.messages.create`, and the token is read from `response.stop_details`.